Engineers looking for an online, scheduled session on Claude Code can pick among several dates, because Anthropic and Tenex offer their workshop repeatedly and let each attendee select a preferred day and time on a form. This recurring event, with multiple sessions available, is called the Virtual Claude Code Workshop.